A person screened a second time for a trial should keep the participant number given at the first screening. That second screening is open to individuals whose screen failure, meaning they consented but missed a required criterion, was due to a modifiable factor named in the protocol. Both points come from the customizable example text in Section 5.4 of the NIH-FDA clinical trial protocol template for Phase 2 and 3 trials, which Anthropic's clinical-trial-protocol skill in anthropics/healthcare carries as an asset.